The Plugins API's list call, `GET /v1/organizations/plugins`, returns plugins from two places at once: the marketplaces owned by the organization and the personal marketplaces of its members. Results are sorted by `created_at` descending, so recently created plugins lead the list. Call it with an Enterprise Admin API key that carries the `read:plugins` scope. Only Claude Enterprise organizations can use the Plugins API. Claude Platform (Claude Console) organizations and organizations with HIPAA readiness enabled cannot.